The `ant` CLI is the command-line tool used to sign in to the Claude API from your own computer. On macOS, Linux or Windows Subsystem for Linux (WSL), this curl command installs it:

```bash
curl -fsSL https://platform.claude.com/install/ant.sh | sh
```

Homebrew offers another route on macOS:

```bash
brew install anthropics/tap/ant
```